**The five modes of integration-management**

`integration-management`, a post-closing M&A skill in the corporate-legal plugin of Anthropic's claude-for-legal repository, routes to one of five modes according to the flag it receives:

- `--init` (Mode 1) reads the purchase agreement and builds the phased workplan and consent tracker.
- `--contracts` (Mode 2) imports a contract list from a repository or an upload, then tiers and classifies it.
- `--report` (Mode 3) generates a status report.
- `--update` (Mode 4) takes a manual update or parses an uploaded status document.
- `--export` (Mode 5) produces a CSV or table export.

```
/corporate-legal:integration-management --init [--deal [code]]
```